Kenji maintains the back end of a ticketing startup. Nothing needs to change platforms, but the services run on old releases of Java, Python, and Node.js, and the libraries they use to talk to AWS have fallen behind too. Is a migration tool any use when the problem is only outdated versions?

The AWS Transform plugin for Claude covers this case. Alongside platform migrations such as mainframe COBOL to Java or SQL Server to Aurora, it upgrades language versions for three languages, Java, Python, and Node.js, and it upgrades AWS SDK (software development kit) versions.

Kenji requests an upgrade by asking Claude in plain words. The plugin's marketplace listing gives "upgrade Java to version 21" as its example prompt for upgrading language and SDK versions.